"The agents need to pull our code and send back patches," says the lead of a small team that builds a bicycle rental app, whose repository is on GitHub. With self-hosted Claude Managed Agents, this is configured in the YAML settings file. The host goes under `git.allowed_hostnames`, and the branches that agents can push to go under `git.allowed_push_refs`:

```yaml
git:
  allowed_hostnames:
    - github.com
  allowed_push_refs:
    - refs/heads/agent/
```

After editing the file, the team applies the change. Other Git hosts are listed the same way.

Each allowed branch carries a risk. Agents can force push to any branch that is allowed, which can erase its history. The self-hosted server can't stop this, because only the Git host can block a force push. The team should protect its important branches on GitHub itself.